Devi, a freelance translator on Ubuntu, has downloaded the Claude desktop app's `.deb` file and isn't sure what comes next. Her first try in a fresh terminal printed `E: Unsupported file ./claude-desktop_*.deb given on commandline`.

For Claude Desktop on Linux, which is in beta, a downloaded package can be installed in two ways. She can open the file with a software installer such as GNOME Software. Or she can use apt, running it from the directory where the file sits:

```bash
sudo apt install ./claude-desktop_*.deb
```

The error she saw means that the `claude-desktop_*.deb` pattern found no matching `.deb` file in the directory she was in. The fix is to make sure the download finished, move into the folder that holds the file, and run the same command again there.